Operators choose a program's configuration, and deployments in the field run all of them, so an option being off by default is no reason to drop the code behind it from a security map. Such a path is kept, with its required options noted. It loses its place only if the program refuses those options in combination, in which case it counts as unproven instead of inventory. Anthropic's Claude Security plugin sets this as the standing reachability rule of its Early Reachability Audit.